The head of technology at a boutique advisory firm maintains a dozen separate AI pipelines, each needing its own upkeep. She is considering replacing them with a single assistant and looks for a company that has actually done it.

OffDeal is one example. The AI-native investment bank, which helps founder-led businesses sell their companies, consolidated more than 12 independent agentic workflows into one general-purpose agent named Archie. According to Anthropic's case study, that covered nearly all of OffDeal's AI workloads. Archie is built on the Claude Agent SDK, a collection of tools for building agents on top of Claude Code. It is connected to more than 20 data sources and handles work across every phase of a deal. The earlier separate workflows had been brittle: whenever a standard operating procedure changed, the corresponding workflow broke.